`reference/sources.md` is a reference file of the Clinical Trial Forecast skill, which lives in Anthropic's anthropics/life-sciences GitHub repository and estimates the probability that a registered clinical trial meets its goal. The file sets out which sources each step of a forecast run may use, and how. According to it, the person decides at launch what the run may draw on. Two kinds exist: the run's own files, and outside tools that the person allowed. A run may have either kind or both.